**Q: What's the Decision Memo exercise, and does it assume I'll be using AI?**

The Decision Memo makes no such assumption. It is the exercise in the Delegation and Diligence lesson of Claude Academy's AI Fluency for Creative Work course, and its starting position is no AI. You take one real project and run it through the full outer loop. The lesson covers Delegation (Problem Awareness, Platform Awareness, Task Delegation) and Diligence (the Creation, Transparency and Deployment checks). Your analysis determines whether you opt in to AI at all and, if so, how. The result is a one-page decision that you can stand behind.